**Session resources as sandbox input**

A session resource is a way to place a file inside an agent's sandbox on self-hosted Claude Managed Agents. Attach a file to the session this way and the server copies it to `/mnt/session/uploads`. The copy is read-only, so the agent can open it but can't modify it. This capability belongs to the Files API, which is in preview and needs a file store. Kubernetes deployments must turn on copying too.